Grading week brings hundreds of score lookups to a school's report-card assistant. The Java developer has one lookup tool and wants code that Claude writes to be able to call it while totalling a class's marks.

Programmatic tool calling on Claude Platform fits: a tool names code execution as a permitted caller. It is non-beta in the Anthropic Java SDK, so it runs on `client.messages()`. The key types are `CodeExecutionTool20260120`, `Tool` and `ContentBlockParam`.

On the lookup `Tool`, the developer adds the caller:

```java
.addAllowedCaller(Tool.AllowedCaller.CODE_EXECUTION_20260120)
```

The follow-up request needs one more call. It sends the container id taken from the prior response, which is the variable `response` here:

```java
.container(response.container().get().id())
```

The date in the caller constant, `20260120`, is the same as the date in the code execution tool class used for this feature.